**The `betas` argument of `anthropic_beta_deployments`**

`betas` is an optional List of String argument on the `anthropic_beta_deployments` data source of the Anthropic Terraform provider, which lists Claude Managed Agents deployments. Its values are sent in the `anthropic-beta` header. They are added to two other sets of values: `managed-agents-2026-04-01`, which the data source always sends, and whatever the provider's own `betas` contains.

```hcl
data "anthropic_beta_deployments" "all" {
  betas = var.extra_betas
}
```